Changing the settings of an older meal-delivery agent fails with a 400, and so does opening a fresh conversation with it. Its stored tool list includes a function that someone once named `ant__route_driver`. The name is the cause. In Claude Managed Agents, a custom tool, meaning one that your own application executes, cannot have a name starting with `ant__`.

An agent that already stores such a tool is restricted in two ways. It accepts only an update that sends `tools` without that tool, and a new session that would run with the tool is refused with a 400. The fix is an update whose `tools` holds the function under a permitted name, such as `route_driver`. Updates replace `tools`, so the developer sends the full list, including each custom tool's `permission_policy`. A policy that is left out silently resets to the default.